**My understanding is that an estimator can deliberately quote without confirming the model in rfq-to-quote, but it leaves a trail. Correct?**

Correct. Claude for Manufacturing's rfq-to-quote skill allows an override at Gate 3, the step where the estimator would normally confirm the internal estimating model. The override has to be explicit: the estimator says to quote on the unconfirmed model. The quote then proceeds, with two records attached. The override is written on the internal sheet along with who gave it, and every hour it produced is labelled as resting on an unconfirmed model. An earlier instruction to keep going, given before the model was displayed, is only generic continuation and is different from an override.